Owen writes the copy for a fitness app, and he has just been told that reminders will soon go out by text message and phone alert as well as by email. He wants general guidance on making notifications work across all of these, and the developer beside him wants the same for the implementation.

Both needs fall under `knock-notification-best-practices`, a skill in the Knock plugin listed in the Claude plugin marketplace. The listing describes it as "Comprehensive guidelines for designing, writing, and implementing effective notification systems across email, push, SMS, in-app, and chat channels." Owen's email, text messages (SMS) and phone alerts (push) are three of those five channels. The writing part of the guidelines applies to his copy, while designing and implementing apply to his colleague's work. The skill is one of seven included in the Knock plugin.